Getting a tab change to Claude on the same result as an image takes one small addition: a brief text block, such as `Screenshot captured.`, next to the image. In the browser use tool on the Claude API (`browser_toolset_20260801`), text is what allows the `browser_state` tab inventory to be rendered as a `Tab Context` footer. Without text or a download event, nothing is shown or remembered, and the tab information waits for a later result combining text with `browser_state`. The usual example is an image-only `screenshot` result.